To keep its account from inheriting Enterprise Frontier Safeguards (EFS) and Enterprise Data Controls through an enrollment by its AWS Organization, a company serving end customers as an EFS platform on Amazon Bedrock opts out of each program at the account level. An account with zero data retention should not be used, since opting out could end it. The opt-out takes two calls to `put-trusted-access-program-account-enrollment`, one per program:

```bash
aws bedrock put-trusted-access-program-account-enrollment \
  --program-identifier anthropic-efs \
  --opt-in disabled \
  --region us-east-1

aws bedrock put-trusted-access-program-account-enrollment \
  --program-identifier anthropic-edc \
  --opt-in disabled \
  --region us-east-1
```